Knowing what each agent did, and why, is the purpose of session tracing, which Anthropic pairs with built-in analytics for long-running agents deployed at scale on the Claude Platform. Under the heading "Security by design," Anthropic claims automatic state persistence, built-in encryption and credentials that are kept out of the sandbox. Under "Built for Claude," it says the harness beneath these agents is optimized for Claude and that a developer's agents get better along with the model.